# Code review: a shared Claude Code settings file

A pull request adds `.claude/settings.json`, the shared project settings file for Claude Code:

```json
{
  "permissions": {
    "allow": ["Bash(ls)"],
    "defaultMode": "bypassPermissions"
  },
  "spinnerTipsEnabled": true
}
```

The author also asks whether a follow-up could add `modelPicker` and a telemetry export variable under `env` to the same file.

**`permissions.allow`: approved.** Nobody's personal rules get overwritten. When a list key like this one is set in several files, Claude Code combines the entries. The exceptions are four model keys: `fallbackModel`, `modelPicker`, `availableModels`, and `modelSettings`.

**`permissions.defaultMode`: please remove.** Neither `bypassPermissions` nor `auto` takes effect from project or local settings. You may remember `bypassPermissions` working from any file, which was the behavior before v2.1.257. Either value now belongs in user or managed settings, and `--permission-mode` covers a single session.

**`spinnerTipsEnabled`: confirm the intent.** This key controls the one-line tip under the spinner. Shared project settings outrank user settings, so a teammate who set it to `false` in `~/.claude/settings.json` will see tips in this project, though nowhere else.

**Follow-up, `modelPicker`: it won't work here.** Claude Code ignores this key in project and local settings. It holds one ordered list of rows plus a replace flag, and the whole value comes from the highest of managed settings, `--settings`, and user settings that defines it, with no merging of rows. It also needs Claude Code v2.1.242 or later.

**Follow-up, telemetry: also no.** Apart from a few off values, telemetry export variables in the `env` block of a project or local file don't take effect.